Balance or economy: a team adding semantic search to a Claude product can get either from Voyage AI by MongoDB, a third-party embeddings provider. Size specifications won't settle the question, because both options and their predecessors take 32,000 tokens of context and produce 1024 dimensions by default, or 256, 512, or 2048. For general-purpose and multilingual retrieval that balances quality and efficiency, choose `voyage-4`, whose previous generation is `voyage-3.5`. For latency and cost, choose `voyage-4-lite`, whose previous generation is `voyage-3.5-lite`.